**Q: Security wants a yes or no. The export scripts for the Claude Office add-in can't change anything inside Office, correct?**

Correct. The `claude-for-msft-365-install` plugin provides two scripts, `scripts/export-addin-data.sh` for macOS and `scripts/export-addin-data.ps1` for Windows, and both are read only. They read Office's storage and write only to the folder you name. Nothing in Office is modified, moved or deleted.

Running either one with no arguments just prints what it found, which makes a safe first look:

```bash
./scripts/export-addin-data.sh
```

```powershell
.\scripts\export-addin-data.ps1
```